**Q: A colleague told me the OpenSTAAD MCP Server can reach absolutely everything in STAAD.Pro. Is that what Bentley says?**

Not quite, because Bentley's claim has a condition attached. In its Claude marketplace listing, Bentley Systems says the OpenSTAAD MCP Server can interact with every STAAD.Pro feature that is covered by the OpenSTAAD API. The scope is that API's coverage, since the server works through the OpenSTAAD API. The claim appears under the heading "Fast and flexible," where Bentley also says the server offers minimal latency. Both points, the speed and the breadth of features, are Bentley's own description of its plugin.